`message.usage.cache_read_input_tokens` and `message.usage.cache_creation_input_tokens` are the values to inspect when verifying prompt cache hits in the Anthropic Ruby SDK. Both are read from the `usage` object of the Claude API response. The first counts input tokens read from the cache, and the second counts input tokens used to create a cache entry.

```ruby
message = client.messages.create(
  model: :"claude-opus-5-6",
  max_tokens: 16000,
  system_: [{ type: "text", text: long_system_prompt, cache_control: { type: "ephemeral" } }],
  messages: [{ role: "user", content: "Summarize the key points" }]
)

puts message.usage.cache_read_input_tokens
puts message.usage.cache_creation_input_tokens
```